**Q: I'm the primary owner of our Claude Enterprise organization, and the data team asked me for "a key for analytics." What do I do, and does it change if they want our child organizations included?**

They need a key with the `read:analytics` scope, which is the credential a Claude Enterprise organization uses for the Usage and Cost Analytics API (beta). As primary owner, you do two things in claude.ai, in this order:

1. Turn on the Analytics API.
2. Create the key there.

Child organizations change where the key is made. For a report that spans a parent organization's child organizations, use a `read:analytics` key created at the parent organization level.